`disableDesktopLocalSessions: true`, a managed setting read by Claude Desktop v1.37937.0 or later, changes the environment selector in the desktop app's Code tab. The entry for the user's computer becomes grayed out and unselectable, with the tooltip **Disabled by your organization**. New sessions default to the first SSH connection if one is configured. On Windows the WSL entry is grayed out the same way, although whether WSL sessions run on a managed device at all is governed separately.